**Q: I handle tooling for our marketing department. If we deploy OpenArt across the whole company, what do we get for administration, and can anyone help us with the creative side?**

For company-wide rollout, OpenArt's Claude Marketplace listing says an organization can manage four things in one place: brand assets, SSO (single sign-on), admin controls and shared credits. On the second part of your question, OpenArt has its own creative studio, which offers hands-on support. That support is optional, so a company can roll out the AI video agent platform with or without it.